**If I get a level 2 Warning on claude-code-action, I can still message the other person on social media to sort things out, can't I? That's off GitHub.**

No. Under the Code of Conduct of Anthropic's anthropics/claude-code-action repository, a Warning means no interaction with the people involved for a specified period of time, and that covers external channels like social media as well as community spaces. Unsolicited interaction with those enforcing the Code of Conduct is ruled out too. Warning is the second of four enforcement levels and applies to a violation through a single incident or a series of actions. It carries consequences for continued behavior, and violating its terms may lead to a temporary or permanent ban.